Marta coaches public speakers over video calls and wants her practice-timer app to begin counting when a session opens and stop when it closes, without anyone pressing a button.

In the Zoom Apps SDK, the `onMeeting` event reports meeting lifecycle changes such as start and end. Its event object carries an `action` value, for example `'started'` or `'ended'`. Those two are not presented as the full list: the events reference in the partner-built Zoom plugin's zoom-apps-sdk skill writes the shape as `'started' | 'ended' | ...`, so other values are possible.

Her developer adds `'onMeeting'` to the `capabilities` array in `zoomSdk.config()`, waits for that call to succeed, and then registers the listener:

```javascript
zoomSdk.addEventListener('onMeeting', (event) => {
  // event: { action: 'started' | 'ended' | ... }
});
```

Inside the handler, the timer starts or stops according to `event.action`.